# Worked Example: A Script That Reads, Checks and Rewrites Plugin Settings

This example combines patterns from the parsing guide in the plugin-settings skill of the plugin-dev toolkit (anthropics/claude-plugins-official). The script belongs to a Claude Code plugin whose settings live in the YAML frontmatter of `.claude/my-plugin.local.md`.

It opens with lazy loading, which means parsing settings only when they are needed. Stdin is read first, and a check that needs no file I/O ends the run with `exit 0` unless the tool is `Write`:

```bash
#!/bin/bash
input=$(cat)

tool_name=$(echo "$input" | jq -r '.tool_name')
if [[ "$tool_name" != "Write" ]]; then
  exit 0
fi
```

Only now does the script touch the file. A missing or unreadable file produces an error on stderr and exit status 1:

```bash
FILE=".claude/my-plugin.local.md"
if [[ ! -f "$FILE" ]]; then
  echo "Settings file not found" >&2
  exit 1
fi
if [[ ! -r "$FILE" ]]; then
  echo "Settings file not readable" >&2
  exit 1
fi
```

The frontmatter is parsed a single time, and fields come from that variable rather than from repeated passes over the file. The number `max_size` is tested for digits, then against the guide's example range of 1 to 10000000:

```bash
FRONTMATTER=$(sed -n '/^---$/,/^---$/{ /^---$/d; p; }' "$FILE")
MAX_SIZE=$(echo "$FRONTMATTER" | grep '^max_size:' | sed 's/max_size: *//')

if ! [[ "$MAX_SIZE" =~ ^[0-9]+$ ]]; then
  echo "max_size must be a number" >&2
  exit 1
fi
if [[ $MAX_SIZE -lt 1 ]] || [[ $MAX_SIZE -gt 10000000 ]]; then
  echo "max_size out of range (1-10000000)" >&2
  exit 1
fi
```

To change several fields together, one `sed` takes an `-e` expression per field and writes to a temp file, which `mv` moves over the original. The three variables hold the new values:

```bash
TEMP_FILE="${FILE}.tmp.$$"

sed -e "s/^iteration: .*/iteration: $NEXT_ITERATION/" \
    -e "s/^pr_number: .*/pr_number: $PR_NUMBER/" \
    -e "s/^status: .*/status: $NEW_STATUS/" \
    "$FILE" > "$TEMP_FILE"

mv "$TEMP_FILE" "$FILE"
```